**Q: I keep getting handed these gorgeous one-line proofs, and something about them bugs me, but I can't point to a wrong step. Is there a concrete way to test one?**

There is, in Pattern 40 of the math-olympiad plugin's verifier_patterns.md, named "One-line-proof-too-clean". Extract the proof's key step and state it as a lemma in full generality, not specialized to the objects at hand. Then try to find a 2×2 counterexample to that general lemma.

The reference's own example is the lemma "rank depends only on monomial support", which falls to a pair of 2×2 matrices that share a support and have different ranks. It also says when to reach for the check: run Pattern 40 on any proof that feels too short.